Admin and developer are examples of organization roles in a Claude Console organization, the kind of organization for building with the Claude API. Each member holds exactly one organization role. Members also hold a role in each workspace they can use, a workspace being the part of the organization in which a request to Claude runs. The single organization role and the per-workspace roles exist side by side for the same member.